**What do I do with `incomplete_content`?**

*A paused Claude API response has a field I haven't seen before, `incomplete_content`, next to `content`. Do both go into my next request?*

Only `content` goes back. With Resumable Messages (beta, header `resumption-2026-10-08`), a paused response sorts its output into two places. Finished blocks, such as a complete thinking block, land in `content`. Output that was cut off lands in `incomplete_content`, for example as an `incomplete_text` item. When you resume, send the complete blocks in an assistant message together with the resumption token, and leave the incomplete items out. The API replays incomplete blocks itself on resume, so your client has no need to supply them.